**My understanding is that the advisor-approval step in Claude for Financial Advisors depends on the model obeying its instructions, with nothing in the runtime blocking a write. Have I got that right?**

Yes. Anthropic's README for the plugin lists three guardrails that are "enforced by the model following them, not by the runtime." Advisor approval before any write is the first. The second is that connector-reading subagents never call a connector's write or send tools. The third is that arithmetic happens in a shell that never sees document text. These differ from the plugin's structural guardrails, where file-parsing subagents are allowlisted to read-only tools and connector-reading subagents are denied shell, file-write and web tools.